**My Compliance API project delete came back 503. I take it nothing was deleted and the project is intact?**

Don't count on that. Deleting a project in the new projects experience is not always all-or-nothing. When the project has many sessions, Delete project can need several calls to finish. A 503 that carries no error code, or a 429, can arrive after some of the sessions have already been deleted, and those sessions stay deleted. The error does not roll them back.

For Claude Enterprise admins, this means exporting whatever you must keep before the first call. To see where you stand after an error, call Get project details: if it returns the project, the project is not deleted yet, though it may have fewer sessions.